A volunteer who maintains a bird-sighting log has started a spreadsheet of every place the code calls Claude. The app turns field notes into tidy species entries, it was written for Claude API version `2023-06-01`, and he plans to edit each call by hand to reach `2026-10-21`.

An easier route exists. For upgrading code between those two API versions, the easiest way is this command:

```text
/claude-api api-version
```

The goals of the migration are the same whichever route he takes. The integration switches to `2026-10-21`, the code is updated for each breaking change that affects it and for what a new SDK or CLI version needs, and everything is tested against `2026-10-21` before release. On Amazon Bedrock, that API version is available only for Claude 4.7 and later models.